**Finding out which server is behind a tool call**

A platform engineer logs every tool call in her TypeScript Agent SDK service. To learn which MCP server handled a call, she splits tool names of the form `mcp__<server>__<tool>` on the underscores. That yields a name, but it never tells her where the server was defined.

`McpServerProvenance` answers both questions. It identifies the MCP server that serves an `mcp__*` tool and where that server's definition came from:

```typescript
type McpServerProvenance = {
  name: string;
  source: string;
  built_in?: true;
};
```

`name` is the name the server is registered under. It is the same value `mcpServerStatus()` reports for that server, so her log lines match the status output. `source` gives the origin of the definition: `sdk`, `plugin`, or a configuration scope. She reads it as `mcp_server` on hook inputs such as `PreToolUse`. The type and the fields that carry it require Agent SDK v0.3.274 or later.